**Q: Is there a Moody's listing for Claude, and where would I find it?**

There is. Moody's Credit MCP appears on the Claude marketplace at claude.com/marketplace/plugins/moodys-analytics. The listing carries the tagline "Risk insights, analytics, and decision intelligence" and has an "Add to Claude" link, which opens in a new tab, for adding it to Claude. Note that the address ends in moodys-analytics while the product name on the page is Moody's Credit MCP. The page also describes the data the product includes, the jobs it is meant for, and the tools it offers.